`POST /v1/messages/count_tokens`, the token counting route of Claude Models on Google Cloud (Anthropic managed), requires the Google Cloud IAM permission `messages.countTokens`. Only `get` and `list` permissions are read-only, so `messages.countTokens` falls outside that group. The predefined roles `roles/claude.user` and `roles/claude.admin` include it, while `roles/claude.viewer`, which holds just the `get` and `list` permissions on workspace resources, does not.